Last month Omar, a data engineer, set up a weekly automated job while working inside a Claude Code project. Now he wants to see which recurring jobs came out of that project, and he has been scrolling through old notes to reconstruct the list.

The list already exists. In Claude Code, a project is ongoing work that Claude coordinates across parallel cloud sessions, and scheduled tasks created from a project appear in that project's **Scheduled tasks** view. Omar opens the project and looks at that view to find his weekly job.

A cloud scheduled task, formerly called a routine, is a saved Claude Code configuration that runs automatically. The feature is in research preview, so behavior and limits may change, and it is available on Pro, Max, Ultra, Team and Enterprise plans. Omar can also create and manage scheduled tasks at claude.ai/code/routines.